Spend in a Claude Enterprise organization changes slowly after the defaults, such as the default model, are in place. That slow pace sets how often an admin needs to look: one pass over the analytics dashboard each month reveals a trend early enough that there are still settings to adjust in response. For this reason the recommended review cadence begins at monthly, with tighter intervals reserved for periods such as the first months of a rollout.